The MCP server scope names "local" and "user" in Claude Code are replacements for older names. What became "local" had been called "project", and what became "user" had been called "global". Anyone reading about the earlier "project" scope is therefore reading about the one later named "local". Anthropic made this renaming in version 0.2.49 of Claude Code, its agentic coding tool for the terminal.